**Why do scraps of old output stay on screen in Claude Code until I resize Windows Terminal?**

That symptom comes from how fullscreen rendering updates the display. Fullscreen rendering is Claude Code's research preview mode that draws on the terminal's alternate screen buffer, and between frames it sends only the cells that changed. Certain terminals coalesce those positioned writes incorrectly, so fragments of earlier output linger until the window is resized. Windows Terminal and other ConPTY-backed hosts are where this shows up most often, though other terminals can do it too. To stop it, launch Claude Code with the environment variable `CLAUDE_CODE_ALT_SCREEN_FULL_REPAINT=1`, which replaces incremental updates with a repaint of every cell on every frame.